Automated safety monitoring is the set of Anthropic systems that look for patterns of misuse across many Claude requests. It checks your traffic, and no person sees your content during that check. What can follow depends on the workspace. Under Enterprise Frontier Safeguards (EFS, in beta), Anthropic Human Review is always off, and your own team reviews any findings. On Anthropic-managed storage with Anthropic Human Review turned on, a small, specialized Anthropic team can review what the monitoring finds.